**Archived workspace on a telemetry destination's list: allowed or not?**

It depends on whether the workspace is already there. On the Claude API, an archived workspace can't be added to the workspace list of an OpenTelemetry telemetry destination, which is the list you set with `workspace_ids` under the `include` or `exclude` type. An update can, however, keep an archived workspace that is already on the list.

This matters because `workspace_ids` replaces the whole list on update. If a listed workspace has been archived, you can still send its `wrkspc_...` ID with the others to keep it. Once an update drops that ID, the archived workspace can't be added back to the list.